**Q: New admin here. People in our third-party (3P) Claude Desktop deployment can make their own skills or upload them. Is there a way to have those checked before anyone runs them?**

There is a beta setting for that. Claude Desktop v4.4212.0 (2026-10-29) added `skillScanningEnabled` for 3P deployments. It runs a security scan on each skill that a user creates or uploads, and the scan happens before the skill can be used. A skill that fails the security scan is blocked. Both routes you mention are covered: skills a user creates and skills a user uploads. Keep in mind that the setting was released as beta.